**The two-hop exchange for Entra Workload Identity on AKS**

The two-hop exchange is how a pod on Azure Kubernetes Service (AKS) using Entra Workload Identity obtains a Claude API access token at runtime. In the first hop, the pod reads the Kubernetes-projected service account token from the file at `AZURE_FEDERATED_TOKEN_FILE` and presents it to Microsoft Entra's token endpoint as a federated `client_credentials` assertion. Entra answers with an access token. In the second hop, that Entra access token is exchanged at Anthropic's `POST /v1/oauth/token` for an Anthropic access token.